# What $60 Buys on Different Claude Models

Turning prices around, from dollars per token to tokens per dollar, shows the spread across Claude models. First come the listed rates in USD per MTok (million tokens). Writes place a prompt prefix in the prompt cache, and hits read it.

| Model | Input | 5-minute write | 1-hour write | Hit | Output |
| :-- | :-- | :-- | :-- | :-- | :-- |
| Claude Haiku 4.5 | $1 | $1.25 | $2 | $0.10 | $5 |
| Claude Sonnet 4.6, 4.5, 4 | $3 | $3.75 | $6 | $0.30 | $15 |
| Claude Fable 5.2, Mythos 5.2 | $8 | $10 | $16 | $0.20 | $40 |
| Claude Opus 4.1, 4 | $15 | $18.75 | $30 | $1.50 | $75 |

Spent on output alone, $60 covers 12 MTok on Haiku 4.5, 4 MTok on Sonnet 4.6, 1.5 MTok on Fable 5.2 and 0.8 MTok at the Opus 4.1 rate, the highest in Anthropic's price list.

Cache hits reorder the middle. The same $60 reads 300 MTok on Fable 5.2 but 200 MTok on Sonnet 4.6. Fable 5.2 and Mythos 5.2 also undercut the Fable and Mythos 5.1 and 5 models on every rate.

Claude Haiku 5.5 stretches furthest. It charges a tenth of the Haiku 4.5 rates for prompts up to 100,000 tokens and half beyond that, giving 120 MTok or 24 MTok of output.

Several of these models have restrictions:

- Mythos 5.2 has limited availability.
- Sonnet 4.5 is retired except on Amazon Bedrock (`bedrock-runtime`).
- Sonnet 4 and Opus 4 are retired except on Claude Models on Google Cloud (Google managed).
- Opus 4.1 is retired except on that Google Cloud offering and Bedrock.

On those partner-operated platforms the cloud provider invoices you and publishes the official pricing.